**When a user asks a follow-up about a chart that an MCP tool drew, how should I build the next request's history?**

Append the assistant message exactly as you received it, with no edits, then add the user's new message. Keep sending the `mcp-client-2026-11-21` beta header, the version of Claude's MCP connector that carries images from remote Model Context Protocol tools. Under any other `mcp-client` header, a Messages API request with an image inside an `mcp_tool_result` block returns a 400 error.

Plan for one more effect in long chats: images that you send back count toward that request's image limits. A conversation that has collected several charts includes all of the ones you return in that count.